**Why a folder is missing, or a chat shows as a task, after moving to Claude Enterprise**

A user whose Claude Desktop moved from a cloud provider to Claude Enterprise will find earlier chats listed as tasks, and will find projects, tasks, app preferences, local MCP servers, and most desktop extensions already in place. If a folder is absent from a session or project, there are two possible causes covered by the migration rules. It may be one of a few system or network folders that are skipped, most of which can be attached again. Or it may be a folder excluded by `allowedWorkspaceFolders`.